Raw media in the Zoom Video SDK for Linux is handled in two formats: PCM for audio and YUV in I420 format for video. As the Zoom plugin's Linux API reference for Claude describes it, code that works with PCM audio uses the `AudioRawData` handler, and code that works with I420 video uses the `YUVRawDataI420` handler. YUV processing data is represented by `YUVProcessDataI420`, and the class that serves as the I420 YUV converter is `IYUVRawDataI420Converter`.